**Q: The newest revision of my custom Agent Skill is broken. Will `client.skills.delete` drop just that one so I fall back to the previous revision?**

Don't use it for that. In the Claude API's Python SDK, this call removes the custom Agent Skill together with every one of its versions:

```python
client = anthropic.Anthropic()

client.skills.delete(skill_id="skill_01AbCdEfGhIjKlMnOpQrStUv")
```

The earlier revision you wanted would be deleted too. To run an older revision, set `version` in the Skill's `container` entry to that revision's `skver_...` ID, which the List Skill Versions API returns. Custom Skills are shared across the workspace, and any API key with access to that workspace can read, use and delete them.